The advisor tool and server-side autocompaction are first-party-only beta features, according to the README of Anthropic's computer-use-best-practices demo (anthropics/claude-quickstarts). Their toggles are `enable_advisor_tool` (default `false`) and `enable_autocompaction` (default `true`). Enabling either with `provider != "anthropic"` makes the demo raise a `ValueError` at startup that names the conflicting setting. To proceed, set that setting to `False` or switch the provider.